**Q: If I slip an instruction into `messages` with the system role, who does Claude think wrote it? And is it binding?**

On a Claude model that accepts system messages, Claude treats a `role: "system"` entry as coming from you, the operator of the application:

```json
{
  "role": "system",
  "content": "Plan mode is off. You can edit files."
}
```

This lets you change instructions while the top-level system prompt stays the same on every request, which matters on models with preserved thinking, such as Claude Opus 5.6, where editing that prompt can invalidate earlier thinking.

It isn't binding. A system message doesn't guarantee that Claude follows the instruction. Any real limit, read-only mode for example, has to be applied in the code that runs your tools.